**Q: I'm new to signing AWS requests by hand. How do I authenticate with curl when retrieving a flagged message on Claude Platform on AWS?**

Let curl do AWS SigV4 signing. The example for Get Review Item, in the Claude API's beta Compliance API, does it this way:

```bash
curl https://aws-external-anthropic.$AWS_REGION.api.aws/v1/compliance/review/items/$ITEM_ID \
    -H 'anthropic-version: 2026-10-21' \
    --aws-sigv4 "aws:amz:$AWS_REGION:aws-external-anthropic" \
    --user "$AWS_ACCESS_KEY_ID:$AWS_SECRET_ACCESS_KEY" \
    -H "x-amz-security-token: $AWS_SESSION_TOKEN" \
    -H "anthropic-workspace-id: $ANTHROPIC_AWS_WORKSPACE_ID"
```

Three lines carry the authentication. `--aws-sigv4` takes the string `aws:amz:$AWS_REGION:aws-external-anthropic`, `--user` holds your access key ID and secret access key separated by a colon, and the `x-amz-security-token` header holds your session token. Unlike the direct Anthropic API example, this call contains no `Authorization: Bearer` line.